Having finished a beginner tutorial, Tomás, a freelance developer, now has two clients. One wants a Zoom bot that answers in natural language, and the other wants a bot that pulls from an outside service and stores results. He needs examples one step harder than a tutorial.

The Team Chat samples reference in the Zoom plugin for Claude (in Anthropic's `knowledge-work-plugins` repository) rates six Node.js samples Intermediate, each with its own focus:

- `zoom-chatbot-claude-sample`: LLM (large language model) integration pattern
- `unsplash-chatbot`: API integration plus database
- `zoom-cohere-chatbot-sample`: Cohere LLM integration
- `zoom-cerebras-chatbot-sample`: Cerebras LLM integration
- `zoom-team-chat-shortcut-sample`: shortcuts and UI elements
- `rivet-javascript-sample`: Rivet SDK usage

For the first client, Tomás can study any of the three LLM samples. For the second, `unsplash-chatbot` shows an external API and a database working together.